SharedArrayBuffer is required for three features of Zoom's web SDKs, according to the Web SDK Embedding guide in the partner-built Zoom plugin for Claude. Those features are 720p sending, virtual backgrounds and gallery view. The guide lists them in its cross-origin setup instructions, alongside server examples that set the Cross-Origin-Opener-Policy and Cross-Origin-Embedder-Policy headers.